"Why did freight jump, and why are we over plan on it?" A finance business partner at a food manufacturer hears questions like this every month and has to write an explanation for each line that moved enough to matter.

Such explanations are called flux commentary, and the `variance-commentary` skill in the Claude marketplace's Month End Closer plugin writes them for the month-end close package. It covers every profit-and-loss (P&L) and balance-sheet line that is over threshold. For each such line it makes two comparisons: the current period against the prior period, and the current period against budget. It then explains the driver of the change from the underlying activity, which is the part that answers her colleagues' "why".